# Troubleshooting mid-conversation tool changes in the Claude Messages API (beta)

Mid-conversation tool changes use `tool_addition` and `tool_removal` blocks to offer or withdraw tools between turns. They are in beta on the models that support mid-conversation system messages, such as `claude-sonnet-5-6`.

**The request returns a 400 error about a tool reference.** The block refers to a name that `tools` doesn't declare. On the Claude API, `error.details.error_code` is `tool_reference_unresolved`. Compare the referenced name with the declared names.

**You aren't sure what belongs in the `tool` field.** Unless the block defines a tool in the message, `tool` is one of three references:

| Target | Reference |
| --- | --- |
| A tool declared in `tools` | `{"type": "tool_reference", "name": "..."}` |
| A single MCP connector tool | `mcp_tool_reference` with `server_name` and `name` |
| An entire MCP toolset | `mcp_toolset_reference` with `server_name` |

**The blocks may be in the wrong place.** They belong in the `content` array of a `role: "system"` message, where they may stand alone or share the array with `text` blocks. That message follows the usual placement rules for mid-conversation system messages and must not directly follow a paused turn. The change holds from that message onward.

**The beta header may not match the platform.** `inline-tools-2026-09-15` is supported on the Claude API, Claude Platform on AWS, Claude Models on Google Cloud (Anthropic managed) and Microsoft Foundry. `mid-conversation-tool-changes-2026-07-01` covers those four and adds Amazon Bedrock and Claude Models on Google Cloud (Google managed). Code that moves from the Claude API to Amazon Bedrock therefore needs `mid-conversation-tool-changes-2026-07-01`.